Root-based discovery is the only form of authorization server metadata discovery that Claude.ai uses for a Model Context Protocol (MCP) server without Protected Resource Metadata (PRM), according to a draft announcement in Anthropic's anthropics/claude-ai-mcp repository, effective January 8, 2026. For the example server `https://mcp.example.com/v1/mcp`, Claude.ai tries this URL:

```
https://mcp.example.com/.well-known/oauth-authorization-server
```

It no longer attempts the path-aware version:

```
https://mcp.example.com/.well-known/oauth-authorization-server/v1/mcp
```